**Claude API, Workload Identity Federation from Kubernetes: how do I tell that the token exchange worked?**

Check two fields in the exchange response. The exchange trades your pod's projected service account token (a JWT signed by the cluster) for an Anthropic access token. When it succeeds, the response carries an `access_token` whose value begins with `sk-ant-oat01-`, together with `expires_in`, which is measured in seconds. An exchange that fails looks quite different: it returns a `401` `authentication_error` whose message is `Authentication failed`, and the reason for the denial appears on the authentication history page in the Claude Console.